**Q: What does the designer behind Claude Design mean when he talks about making work "alive"?**

Nate Parrott of Anthropic takes the idea from Bret Victor's talk "Stop Drawing Dead Fish," which he says every designer should watch at some point. He quotes its blurb: "Everything we draw should be alive by default." In his July 24, 2026 article, Parrott encourages designers, in Claude Design or any other tool, to think about how to make their creations alive. His favorite Claude Design creations are those that don't fit into existing boxes: docs with interactive simulations, slide decks that talk to you, diagrams that are also videos, and designs that are also their own editors. He credits code, specifically HTML, as the creative medium.